The hidden-character check on Claude Tag Bundle `instructions` returns `400` for content such as control characters, but tabs, line feeds, and carriage returns don't count as hidden. A separate check refuses non-empty text that has no visible character. The API skips both checks when the text sent is identical to the stored instructions. This applies to Update Bundle in the Claude Tag API, in beta for Claude Enterprise organizations only.